**Claude Platform on AWS customer here. Where do I look up how much Claude Code we're using?**

Open the Claude Console and go to the **Usage** page. That page is where Claude Platform on AWS customers view Claude Code usage.

You may come across the Claude Code Analytics API, the Admin API endpoint at `/v1/organizations/usage_report/claude_code` that returns daily aggregated Claude Code metrics. It is offered on the Claude API. On Claude Platform on AWS, the Console's **Usage** page is the route to take instead, so don't design your reporting around calls to that endpoint.